The stop reason `max_tokens` appears when a Claude API response hits its output cap, which counts thinking and response text together. For a request using adaptive thinking (`thinking: {type: "adaptive"}`, on Claude 4.6 and later models or Claude Mythos Preview), a result of `stop_reason: "max_tokens"` has two remedies. One is to raise the `max_tokens` value so both parts fit. The other is to lower the `output_config.effort` level, the setting that controls thinking depth.